# Briefing: Raw Video Frames in the Zoom Meeting SDK for Windows

**Subject.** The self-rendered approach to custom meeting UI, as documented by the Meeting SDK (Windows) skill in the Zoom plugin of the anthropics/knowledge-work-plugins repository.

**What the app receives.** After decoding video internally, the SDK passes per-participant YUV420 frames to the app. Each carries Y, U and V planes, with metadata for width, height and rotation. The app renders them in its own engine, and D3D11, OpenGL, Vulkan and GDI are the skill's examples.

**APIs involved.** `createRenderer()` makes a renderer for one participant, `IZoomSDKRenderer::setRawDataResolution()` sets the quality, and `IZoomSDKRenderer::subscribe(userId)` binds the renderer to a participant. Two callbacks report frames and status changes:

```
IZoomSDKRendererDelegate::onRawDataFrameReceived(YUVRawDataI420*)
IZoomSDKRendererDelegate::onRawDataStatusChanged(RawDataStatus)
```

**Precondition.** No frames flow until the app calls `IMeetingRecordingController::StartRawRecording()`.

**What it makes possible.** Pixel access allows custom processing such as filters, watermarks, overlays and effects. It also allows picture-in-picture, a separate window for each participant, recording or streaming with effects applied, and unrestricted layout.

**What it costs.** All rendering code falls to the app, as do YUV420 conversion to RGB/BGRA for display and the handling of frame buffers and timing. CPU usage is higher without GPU acceleration.

**Where the skill recommends it.** The approach suits custom rendering engines, video processing and effects, multi-window layouts, recording with overlays, streaming applications, and research or computer vision.